**Q: My tech lead treats Claude Platform OAuth as a finished, stable API and wants to hard-code everything around it. Is that right?**

No. Claude Platform OAuth, which includes Linked billing (where a customer's Claude organization approves your app and pays for its usage), is a Beta Service. That means prerelease software, provided under your agreement with Anthropic, such as the Commercial Terms of Service, and under the Service Specific Terms. While the beta runs, its endpoints, its parameters and its behavior can all change, so code that assumes today's shapes may need updating. Anthropic also warns that the service might not be suitable for production use, and your lead should weigh that before building on it.